The second half of `end_running_calls()`, in Anthropic's Python async tool loop tutorial for the Claude Messages API, runs once the closing results are collected in the list `unsent`:

```python
running.clear()
packages.clear()
stop.set()
executor.shutdown(wait=False, cancel_futures=True)
if unsent:
    add_results(unsent)
```

It empties `running` and `packages`, which track the open background calls and their package names. `stop.set()` and the executor shutdown then halt the background work. `add_results`, the helper that stores tool results in `messages`, is called only when `unsent` holds something.